**Importing and constructing `BetaLocalFilesystemMemoryTool`**

`BetaLocalFilesystemMemoryTool` is a finished handler for the Claude API memory tool that stores Claude's memory on the local filesystem. The Python and TypeScript SDKs both ship it. In Python it comes from `anthropic.tools`, and its `base_path` argument names the directory used for storage:

```python
from anthropic.tools import BetaLocalFilesystemMemoryTool

memory = BetaLocalFilesystemMemoryTool(base_path="./memory")
```

With this object you do not write the memory commands yourself. It is one of the SDK's beta helpers, though the memory tool needs no beta header.